Kwame's spreadsheet lookup keeps reporting unmatched items that are obviously the same transaction. The US entity typed an invoice reference one way, the EMEA entity typed it slightly differently, and his VLOOKUP treats them as strangers. He clears them by eye each month.

When he moves the intercompany reconciliation to Claude Cowork, his prompt should specify the matching method. References never line up perfectly across entities, so he asks for a fuzzy match, one that pairs items which are close without being identical. The wording "fuzzy-match by amount and reference" tells Cowork both how to match and which fields to use. That request catches the near-misses a VLOOKUP drops. In the same prompt he can ask Cowork to sort the remaining differences into timing, rounding and true breaks and write the recon workbook to his working folder.